The `ttl` key in the `caching` field of the Claude API advisor tool (beta) accepts `"5m"` or `"1h"` and defaults to `"5m"`. Every call to the advisor model writes a cache entry at that TTL (time to live), so that later calls in the conversation read the stable prefix of the advisor's prompt. This definition selects the longer value:

```json
{
  "type": "advisor_20260301",
  "name": "advisor",
  "model": "claude-opus-5",
  "caching": {"type": "ephemeral", "ttl": "1h"}
}
```